A wedding planning assistant sends each Messages API request to either Claude Haiku 4.5 or Claude Haiku 5.5, and a couple's long chat about seating charts can bounce between the two. The developer assumes the hop works the same in both directions and plans a single test for it.

Two tests are needed, because the directions differ. The model's reasoning travels in thinking blocks, which are content blocks returned alongside the answer. When the chat moves from Claude Haiku 4.5 to Claude Haiku 5.5, that reasoning is kept. On the way back it is lost: Claude Haiku 4.5 can't read thinking blocks written by Claude Haiku 5.5, so the API drops them from any request addressed to Claude Haiku 4.5. No error marks the drop. In both directions, the router should keep sending the conversation's whole history.